**Running an API-only server**

A ticketing platform's backend drives all of its agents from code, and nobody on the team uses the browser page that its self-hosted Claude Managed Agents server shows. The operations engineer would like the page gone without disturbing the product.

That page is the console, which the server serves by default at the same address as its API. A single setting turns it off. She adds `serve: false` to the `console` section of the settings file, creating the section if the file doesn't have one:

```yaml
console:
  serve: false
```

Then she restarts the servers. After the restart, the server no longer serves the console. Agents and sessions keep working through the API, so the ticketing backend's calls carry on as before.